Background compaction, summarizing while a conversation continues, is in beta behind the header `compact-2026-09-04`. Platforms: the Claude API, Amazon Bedrock, Claude Platform on AWS, Claude Models on Google Cloud (Google managed) and Microsoft Foundry. On Amazon Bedrock `bedrock-runtime`, it works through the InvokeModel API with the beta in the request body. Supported models, with availability differing by platform:

- Claude Fable 5.2, 5.1, 5
- Claude Mythos 5.2, 5.1, 5, Mythos Preview
- Claude Opus 5.6, 5.5, 5, 4.8, 4.7, 4.6
- Claude Sonnet 5.6, 5.5, 5, 4.6
- Claude Haiku 5.5